The `allowed-tools` frontmatter field of a Claude Code slash command, which specifies the tools the command can use, has three patterns listed in the command-development skill of Anthropic's plugin-dev plugin. `Read, Write, Edit` names specific tools. `Bash(git:*)` allows Bash with git commands only. `*` covers all tools, and the skill describes it as rarely needed. The first two patterns can appear together:

```yaml
---
allowed-tools: Read, Write, Edit, Bash(git:*)
---
```